Admin rights over a Claude Console organization can show up in a terminal window where you never signed in as an admin. The active profile of the `ant` CLI is shared among your shells, so any client that uses it may act with organization-wide access once an admin profile becomes active. This lasts until the earlier profile is restored. The cause is the `org:admin` sign-in, `ant auth login --profile admin --admin`, which activates the profile named `admin`.